Type annotations are going into a bird-identification service, and the maintainer stops at a helper that calls Claude through `.with_raw_response`, the Anthropic Python SDK property for reaching the raw HTTP response. What type comes back, and where is the underlying HTTP object?

With the synchronous `Anthropic` client, these methods return an `APIResponse`. Its `.http_response` attribute holds the `httpx2.Response`, from `httpx2`, the library that the SDK uses to send requests.

The service also has an async worker, where the answer differs. `AsyncAnthropic` returns an `AsyncAPIResponse`, and four of its methods must be awaited: `.parse()`, `.read()`, `.text()`, and `.json()`.

```python
from anthropic import AsyncAnthropic

client = AsyncAnthropic()


async def describe() -> None:
    response = await client.messages.with_raw_response.create(
        max_tokens=1024,
        messages=[{"role": "user", "content": "Describe a kestrel."}],
        model="claude-opus-5-6",
    )
    message = await response.parse()
    print(message.content)
```

The synchronous helper calls `response.parse()` with no `await`.